**When a dynamic workflow hits a limit on self-hosted Claude Managed Agents, does the extra work get queued or does it fail?**

That depends on which limit it reaches, because these three behave differently:

- **`workflows.max_agents_per_run`** (default `1000`) is the total number of agents that one run can start. A run that requests more ends in an error.
- **`workflows.max_live_threads_per_run`** (default `64`) is how many agents one run can have at once. The agents beyond it wait.
- **`workflows.max_open_runs`** (default `10`) is how many runs one session can have open. At the limit, the server refuses to start another. Ten is also the maximum, so you can only lower it.

With the defaults, a run that needs 500 agents proceeds with up to 64 at a time, while one that requests 1,200 ends in an error.